Projects still on a Claude 4.x model can build an agent that reasons between tool calls if the model is one of these: `claude-haiku-4-5-20251001`, `claude-opus-4-5-20251101`, `claude-sonnet-4-6`, `claude-opus-4-6`, `claude-opus-4-7` or `claude-opus-4-8`. Those are the 4.x entries supported by Anthropic's tutorial "Build an agent that thinks across tool calls" for Claude Platform. The tutorial's own Python requests set `max_tokens=16000` and use a newer model, `claude-opus-5-6`.